**My HTTP wrapper refuses to send anything without `anthropic-workspace-id`. Is that rule too strict for Claude Platform on AWS?**

Slightly. Inference and resource calls target a workspace, so they do carry its ID in that header. The Admin API's workspace endpoints are an exception and don't require it.

They have other ways to know their target. Creating a workspace and listing workspaces act on the organization as a whole. Getting, updating, or archiving a workspace identifies it through the workspace ID in the URL path, a value such as `wrkspc_01AbCdEf23GhIj`. Your wrapper can make the header optional for those five operations and keep requiring it for inference and resource requests.